An Elixir backend for a locksmith-training course builds its HTTP requests to the Claude API by hand, with no SDK in between. The developer wants a declined question to go to another model, but only after his own rules about course level have been checked.

Client-side fallback, the beta middleware that retries refused requests on a list of models, is not the fit here. It runs inside the Claude SDKs, and this service both calls the API over HTTP and needs custom logic. Either reason alone points to the same approach: write the retry yourself, using fallback credit. Fallback credit is what keeps a cached conversation from being billed as a second cache write when it is retried on another model. The middleware redeems that credit for SDK users; a hand-written retry has to use it in its own code.